Adaeze leads a team at an events company, and a junior engineer has handed her a script that adds a host to Zoom and then books that host's first call. It works in the demo. She wants to know what to require before it runs unattended.

The Zoom plugin's "User and Meeting Creation Chain" guide includes three best practices that fit her review:

- **Implement rollback logic.** Clean up if later steps fail. The guide's example deletes the newly created user when the error message includes the word "meeting".
- **Validate input early.** Check email format before making API calls. Invalid user data is the guide's listed cause of 400 Bad Request errors.
- **Log all operations.** Logs aid debugging and audit. The guide's example logs user creation, the wait for activation and meeting creation.

Adaeze adds the three items to the pull request.